Code sessions on an SSH host might fail to start after computers moved to Claude Desktop v20.24353.0 (2027-01-05) if the host's Claude Code is installed by its administrator and the right version was missing. The order mattered: the new version went on the hosts first, and computers updated afterward. The version the hosts required was Claude Code 2.1.359.